What should a property-listing backend do when the server refuses the agent's request to remove a listing? One developer had started writing code to send the agent an error message by hand, plus a button to force the removal through.

The tool, `remove_listing`, is a custom tool in Claude Managed Agents (beta), meaning the backend executes it, and its permission policy is `auto`, under which the server decides to allow, deny or ask. When a call arrives with `evaluated_permission` set to `deny`, the backend should skip it and leave the listing untouched. The agent receives a tool result saying the call was denied, so it learns the outcome.

The force button cannot work through the API. A `user.tool_confirmation` for a call whose `evaluated_permission` is not `ask` is rejected with a 400 error, and a client cannot override calls that the server denied under `auto`.